**Decision guide: which Claude Code event answers the question?**

Claude Code exports named events through OpenTelemetry. These four questions each point to a different one.

**Which API requests failed even after retrying?** Use `claude_code.api_retries_exhausted`. It is logged once for a request that fails after more than one attempt, and it accompanies the final `api_error` event.

**How are people using `@`-mentions in prompts?** `claude_code.at_mention` records mentions as Claude Code resolves them. Do not treat it as a complete count, because early exits such as permission denials, oversized files, PDF reference attachments, and directory listing failures produce no event.

**When do hooks begin running?** Watch `claude_code.hook_execution_start`, which fires as one or more hooks start for a covered hook event. The session and model group is `SessionStart`, `Setup`, `PreModelSwitch`, and `PostModelSwitch`. Subagents and tasks are covered by `SubagentStart`, `SubagentStop`, `TaskCreated`, `TaskCompleted`, and `TeammateIdle`. Prompts and turns contribute `UserPromptSubmit`, `UserPromptExpansion`, `PreSkillShellCommand`, and `Stop`. For tool calls, the events are `PreToolUse`, `PostToolUse`, `PostToolUseFailure`, `PostToolBatch`, `PermissionRequest`, and `PermissionDenied`.

**How much text do hooks return?** Choose `claude_code.hook_execution_complete` on Claude Code v2.1.280 or later. `stdout_chars` totals stdout from the matching hooks that succeeded. `additional_context_chars`, `system_message_chars`, and `initial_user_message_chars` total the characters returned in `additionalContext`, `systemMessage`, and `initialUserMessage`. `num_outputs_persisted` counts the outputs that exceeded the 10,000-character cap and that Claude Code saved to a file.